After an upgrade to the `anthropic` Python SDK 1.x, an error reporter in a flashcard-generation app stops recording details for failed Claude requests. The branch is guarded by `isinstance(err.response, httpx.Response)`, where `err` is an `APIStatusError`.

SDK 1.x returns HTTP objects from `httpx2`, the maintained fork of `httpx`, so the check names the wrong class. For objects coming out of the SDK, the breaking change is narrow: it touches only `isinstance` checks and annotations naming `httpx.Response`, `httpx.Request`, `httpx.Headers` or `httpx.URL`. Each switches to its `httpx2` equivalent.

```python
import httpx2

def has_http_response(err) -> bool:
    return isinstance(err.response, httpx2.Response)
```

Attribute access needs no edits, because the `httpx2` types have identical attributes. Searching the project for those four class names shows the developer where to look.